**I assumed `model` in a Claude Code skill always switches the model. Why does it sometimes seem ignored?**

The `model` field in `SKILL.md` frontmatter sets the model for the turn when you run the skill yourself with `/name`. It accepts the same values as the `/model` command, or `inherit` for the active model.

When Claude is the one that runs the skill, the session keeps its current model. That can also happen in plan mode, in auto mode, or under model restrictions.

Forked skills treat the field differently. With `context: fork`, which runs the skill in a forked subagent, the value becomes that subagent's per-invocation model.

```yaml
---
name: my-skill
context: fork
model: inherit
---
```